**Q: When I drive Claude Code from my phone, I assumed `/extra-usage` and `@` file suggestions were off the table. Are they terminal-only?**

Both reached Remote Control clients, meaning the mobile and web clients connected to a Claude Code session, in Claude Code 2.1.113 on April 17, 2026.

That release made the `/extra-usage` command work from Remote Control on mobile and web. It also let Remote Control clients query `@`-file autocomplete suggestions, the file completions offered for an `@` mention. If either one is unavailable to you, run `claude --version` and check that your Claude Code installation is 2.1.113 or later.